**Q: Token overhead of multi-agent versus single-agent?**

Typically 3 to 10 times more tokens for an equivalent task. That is Anthropic's figure, from its January 23, 2026 article "Building multi-agent systems: When and how to use them," where a multi-agent system means several LLM instances running with separate conversation contexts, coordinated through code.

Anthropic attributes the extra consumption to three things. Each agent needs a context of its own. The agents have to exchange messages in order to coordinate. And results must be summarized whenever they pass from one agent to another. In a parallel research setup, for example, these tokens are the price of the wider coverage that the subagents provide.